**Finding a tool's MCP server in hooks and permission checks**

Code that reacts to a tool call in the TypeScript Agent SDK can see which MCP server serves that tool, provided the SDK is v0.3.274 or newer. Hook handlers for `PermissionRequest`, `PermissionDenied`, `PreToolUse`, `PostToolUse` and `PostToolUseFailure` read it from `mcp_server` on the hook input. `CanUseTool` receives it in its options, spelled `mcpServer`. For a tool that no MCP server provides, the field is left out in both places, so code has to handle its absence. The value in either spot is an `McpServerProvenance` object, holding the server's `name` and `source`.